**Reading or changing one Bedrock agent in Go**

The path /v1/agents/{agent_id} serves two purposes in the beta Bedrock namespace of anthropic-sdk-go, and the HTTP verb separates them. A GET fetches the agent, while a POST updates it. Either way the caller gets back `*anthropic.BetaManagedAgentsBedrockAgent`. In Go, the fetch is `client.Beta.Bedrock.Agents.Get` and the change is `client.Beta.Bedrock.Agents.Update`, each with its own params type.

```go
var getParams anthropic.BetaBedrockAgentGetParams
agent, err := client.Beta.Bedrock.Agents.Get(ctx, agentID, getParams)

var updateParams anthropic.BetaBedrockAgentUpdateParams
agent, err = client.Beta.Bedrock.Agents.Update(ctx, agentID, updateParams)
```